An associate with the release and forecasts in hand needs one layout that sets actual results beside expectations. Step 3, Extract Key Metrics, of the earnings-analysis skill in Anthropic's financial-services repository (earnings-reviewer plugin) gives Claude this template:

```
REPORTED RESULTS vs. ESTIMATES:
─────────────────────────────────────────────────
                    Reported    Our Est    Consensus    Beat/(Miss)
Revenue             $X,XXX      $X,XXX     $X,XXX       $XX (X%)
Gross Margin        XX.X%       XX.X%      XX.X%        XXbps
EBITDA              $XXX        $XXX       $XXX         $XX (X%)
Operating Profit    $XXX        $XXX       $XXX         $XX (X%)
EPS (Adjusted)      $X.XX       $X.XX      $X.XX        $X.XX
EPS (GAAP)          $X.XX       $X.XX      $X.XX        $X.XX

KEY BUSINESS METRICS:
─────────────────────────────────────────────────
[Metric 1]          XXX         XXX        XXX          +X% YoY
[Metric 2]          XXX         XXX        XXX          +X% YoY
[Metric 3]          XXX         XXX        XXX          +X% YoY
```

The four columns show the reported figure, the firm's own estimate, the consensus estimate and the beat or miss. Six financial lines come first, from revenue down to adjusted and GAAP earnings per share. A second block lists key business metrics, where the last column shows year-over-year change.